A developer working with Aurora DSQL may need to load data, change a schema, run a migration or execute queries, and may also need to diagnose a query plan or a cluster's performance. The Claude marketplace listing for the Databases on AWS plugin assigns all of these tasks, along with application development, to a single included component. That component is named dsql, and its description opens with "Build with Aurora DSQL."